**SSH works when I clone by hand. I type my passphrase and it goes through. Why can't Claude Code add our private marketplace the same way?**

Typing the passphrase is the step Claude Code can't do. It runs `git` with interactive prompts switched off, so an SSH clone of a private plugin marketplace has two requirements on your machine. First, the key has to be usable with no passphrase prompt, and loading it into `ssh-agent` is one way to get there. Second, the git host needs an existing entry in your `known_hosts` file before Claude Code connects. Since your manual clone asks for the passphrase, load the key into `ssh-agent`, then run `/plugin marketplace add` again.